Secret-level handling covers more than credentials in a project built on the Anthropic Terraform provider. A plan that you save counts as a secret, and so does every state or plan artifact that exists in CI. For version control the rule is absolute: no commit should ever include a `.tfstate` file.